**Q: I'm new to Claude and a bit lost. What plans can I choose from, and is the listed price exactly what I'll pay?**

Claude's pricing page at claude.com/pricing lists seven plans in two groups. The four individual plans are Free, Pro, Max and Ultra. The three plans for organizations are Team, Enterprise (self-serve) and Enterprise (sales-assisted).

The listed price may not be your final amount, because the prices shown don't include applicable tax. Anthropic also states that prices and plans are subject to change at its discretion. Usage limits apply as well, on the individual plans and on the organization plans.